**What goes into the testing workpaper that the sox-testing skill builds for each control?**

The sox-testing skill (Finance & Accounting plugin, Anthropic's anthropics/knowledge-work-plugins repository) uses a template headed "SOX CONTROL TESTING WORKPAPER." Its header records the control's ID, description, owner, type, frequency, key status, relevant assertions and testing period. The tester fills in the owner.

Next comes the test objective, which is to determine whether the control operated effectively throughout the testing period, followed by test procedures and expected evidence such as a signed approval form. A results table marks Pass/Fail for each sample, and an exceptions table captures the description, root cause, compensating control and impact. The workpaper ends with a conclusion and dated "Tested by" and "Reviewed by" sign-offs.